# Lab exercise: test fixtures for computer use action handlers

Your own computer use environment for the Claude API has four parts: a virtualized or containerized environment suited to computer use, code that implements the tool's actions, an agent loop that calls the API and runs each `tool_use` block through that code, and an API or UI where user input starts the loop. This exercise tests the second part without the other three. The `computer-use-demo` reference implementation in the `anthropics/claude-quickstarts` GitHub repository contains every component and is meant as a starting point.

With `computer_toolset_20260801`, each action is a member tool. A call names the member in `name`, carries `"toolset_name": "computer"`, and puts only that member's parameters in `input`. These Python fixtures mirror three such calls:

```python
SCROLL_DOWN = {
    "name": "scroll",
    "toolset_name": "computer",
    "input": {"coordinate": [500, 400], "scroll_direction": "down", "scroll_amount": 3},
}

TAB_FOUR_TIMES = {
    "name": "key",
    "toolset_name": "computer",
    "input": {"text": "Tab", "repeat": 4},
}

WHERE_IS_CURSOR = {
    "name": "cursor_position",
    "toolset_name": "computer",
    "input": {},
}
```

Write one assertion for each fixture.

1. `SCROLL_DOWN` should turn the wheel downward by three clicks at the point 500, 400. The amount counts scroll-wheel clicks. Add a variant without `coordinate`, which scrolls at the current cursor position.
2. `TAB_FOUR_TIMES` should send the Tab key four times from a single call. A handler that ignores `repeat` presses it once. The parameter is optional, runs from 1 to 100, and defaults to 1.
3. `WHERE_IS_CURSOR` arrives with empty input, so the handler must not expect any fields. Its answer is brief text such as `X=512, Y=384`, measured in screenshot pixels. If your environment downsizes screenshots, the reported position has to be in the space of the downsized image.